At a small insurer, a junior developer has been asked to let call-center staff watch customers fill in a claim form, while certain boxes stay hidden from the staff. She wants to know where that rule is actually written.

In the Zoom Cobrowse SDK pattern shown by the Form Completion Assistant use case of the partner-built Zoom plugin (Anthropic's knowledge-work-plugins repository), hiding happens in the settings object passed to the SDK. Its `piiMask` entry takes a `maskType` of `"custom_input"` and a `maskCssSelectors` string of CSS selectors. Fields that match those selectors are hidden from the support agent.

```javascript
const settings = {
  piiMask: {
    maskType: "custom_input",
    maskCssSelectors: ".pii-mask"
  }
};
```

She then adds `class="pii-mask"` to each input that should be hidden, as the use case's sample loan form does for the SSN field, and passes `settings` to `ZoomCobrowseSDK.init`.